**No delta events when streaming a compaction summary?**

*My stream handler builds content by concatenating `content_block_delta` events. It works for normal Claude replies, but for a compaction request it ends up empty. What am I missing?*

There are no deltas to collect. When you stream an on-demand compaction response from the Claude API (beta header `compact-2026-09-04`), the `compaction` block, which holds the summary and its signature, is delivered in one piece. A single `content_block_start` event contains the full block, and `content_block_stop` comes next. No `content_block_delta` event is sent. Read the block from the start event. Your handler should also tolerate `ping` events, which may show up ahead of those two events or between them.